**New to this. When Claude Ship reviews my pull request, what kind of comments will I actually get?**

The comments come from Code Review, one of the three agents in Anthropic's Claude Ship product for GitHub pull requests. It uses multiple agents to look for bugs that can break production, then posts what it finds. Each finding runs a few sentences and states three things: the problem, what triggers it, and the fix. Findings are also ranked as Important, Nit or Pre-existing. Since Claude Ship uses AI, Anthropic cautions that it may miss bugs, security vulnerabilities or other issues.